Turning off thinking, which makes Claude answer without reasoning first, is available through the Messages API for ten models on the Claude API, Amazon Bedrock (bedrock-runtime), Claude Platform on AWS, Claude Models on Google Cloud (Anthropic managed and Google managed) and Microsoft Foundry (hosted on Anthropic). They are Claude Opus 5, Opus 4.8, Opus 4.7, Opus 4.6, Opus 4.5, Sonnet 5.5, Sonnet 5, Sonnet 4.6, Haiku 5.5 and Haiku 4.5. Opus 5 and Haiku 5.5 take `thinking.type` `disabled`, and Sonnet 5.5 takes `between_tools`, each at `high` effort or lower.